To grab attention on social media, a post can open with a question, a bold statement or a number as its very first line. After that hook come either a short narrative or 2-4 concise points, then a prompt for the reader's next step (commenting, clicking, sharing or tagging), and 3-5 relevant hashtags depending on the platform. Anthropic's marketing plugin sets out this hook, body, call to action and hashtag pattern in its `content-creation` skill.